Three people at a meetup had each built a Claude Code plugin, and each assumed the next step was a full catalog of their own. None of them needed a plugin marketplace, which is a repository with a `.claude-plugin/marketplace.json` file serving a chosen group with plugins and updates.

Wen, a technical writer, wanted two colleagues to try her one plugin. She can send them the plugin's directory or a `.zip` of it.

Olu, an open-source maintainer, wanted anyone at all to be able to get his plugin. The route for offering a plugin to everyone is to submit it to Anthropic's directory.

Marta, a freelance developer, only wanted her plugin for her own work. She can load it in Claude Code with `--plugin-dir` or save it in her skills directory.